An office manager is about to sign a vendor's data agreement and admits that no lawyer has seen it. She can book time with one but doesn't know what to bring.

The dpa-review skill in the privacy-legal plugin of Anthropic's claude-for-legal repository covers this. When a user whose Role is Non-lawyer has not reviewed a Data Processing Agreement (DPA) with an attorney before signing, Claude generates a one-page brief to take to one. It contains:

- the counterparty;
- the direction, meaning whether the company is processor or controller;
- the terms that deviate from the playbook (the team's configured DPA positions) and how they were resolved;
- any open fallback decisions;
- the three things to ask the attorney before executing.

The skill provides the brief because it regards signing as a legal act that binds the company.